An advisor who starts a portfolio review in Claude for Financial Advisors is meant to receive a timing notice rather than a request for permission to continue. The notice, given as soon as Claude has the household, says that the review can take a few minutes once portfolio data starts flowing across steps. The reasoning in Anthropic's `portfolio-rebalance-review` skill is that invoking the skill is already the go-ahead to run the review.